**Q: I run accounts on several networks and I'm tired of checking each one separately. Can Windsor.ai for Social Media put my numbers next to each other?**

Yes, cross-channel comparison is the purpose its Claude marketplace listing gives. The listing calls Windsor.ai for Social Media "a focused workspace for organic social." It connects your accounts on Instagram, Facebook, TikTok, YouTube, LinkedIn, Threads and Google Business Profile, and with those connected you can compare three things across channels: reach, engagement and follower growth. If you post on both Instagram and LinkedIn, for instance, you could ask Claude to set follower numbers from the two channels side by side.